**Q: Which Claude model IDs support thinking?**

Thinking, where Claude reasons through a problem before it answers, is supported on these models on Claude Platform, grouped by family:

- Fable: `claude-fable-5-2`, `claude-fable-5-1`, `claude-fable-5`
- Mythos: `claude-mythos-5-2`, `claude-mythos-5-1`, `claude-mythos-5`, `claude-mythos-preview`
- Opus: `claude-opus-5-6`, `claude-opus-5-5`, `claude-opus-5`, `claude-opus-4-8`, `claude-opus-4-7`, `claude-opus-4-6`, `claude-opus-4-5-20251101`
- Sonnet: `claude-sonnet-5-6`, `claude-sonnet-5-5`, `claude-sonnet-5`, `claude-sonnet-4-6`
- Haiku: `claude-haiku-5-5`, `claude-haiku-4-5-20251001`

That makes twenty models across five families. Two of the IDs carry a date suffix, `claude-opus-4-5-20251101` and `claude-haiku-4-5-20251001`, so copy those in full when you configure your application.